**`NewToolRunner` (Go) and `ToolRunner` (C#) order their arguments differently**

`client.Beta.Messages.NewToolRunner` in Go and `client.Beta.Messages.ToolRunner` in C# both create the tool runner, the beta helper in Claude's SDKs that executes tools and manages the conversation. Each accepts tools plus request parameters, in opposite sequence. Go puts the tools ahead of the parameters, whereas C# begins with a `MessageCreateParams` object and follows it with the tools.

```go
runner := client.Beta.Messages.NewToolRunner(tools, params)
```

```csharp
var runner = client.Beta.Messages.ToolRunner(
    new MessageCreateParams
    {
        Model = Model.ClaudeOpus5_6,
        MaxTokens = 1024,
        Messages = [new BetaUserMessageParam { Content = "What's 15 + 27?" }],
    },
    [getWeatherTool, calculateSumTool]
);
```